Rosalind Achterberg runs infrastructure for a large freight logistics company that owns its own data center. Her team already hosts most of its systems there, and she wants to know whether Claude can run in the same building, with the text sent to it and the text it returns staying on site.

On Dec 2, 2026, Anthropic announced that Claude via AWS AI Factories is now available. It lets enterprises run Claude in their own data center, so inputs and outputs stay on premises. One condition applies from the start: the offering is open to enterprises in approved geographies. Rosalind's first question is therefore whether her data center's location qualifies, and Anthropic directs enterprises that want to ask about running Claude in their own data center to contact their Anthropic account team.